Lucas publishes an open-source web framework whose documentation says that routes are open until the application adds its own login. He worries that an audit will flag every handler as an accidental exposure.

For a library or framework, the early reachability audit in the Claude Security plugin for Claude Code (stage 2 of the attack-surface-analysis skill) treats the documented default posture as developer intent. Code that is early because the embedding application configures no boundary is classified intended-early and noted as such.

Intended-early means that running before the boundary is deliberate, as opposed to unintended-early, where reachability comes from dispatch structure, a missing or late guard, or an ordering accident. Lucas's open-by-default handlers would thus appear in the ranked inventory with that note and receive scrutiny in proportion to their exposure, without being counted as unintended-early findings.